More than 2 parameters fixed before a project starts is the warning sign that Anthropic's Bio-Research plugin checks for, since over-constraining early yields a poor match between technique and application. A plan to apply spatial transcriptomics to interactions between antigen-presenting cells and T cells in the tumor microenvironment locks in three things at once: technique, cell types and context. One failed assumption then sinks the whole project. The plugin's scientific-problem-selection skill lists this among its ideation traps as "Too Many Fixed Parameters."